**Filling in a feature matrix for Claude Platform. What goes in the Messages API row under models, HIPAA and zero data retention?**

For models, write "all": the Messages API (`/v1/messages`) is available on every Claude model. Under HIPAA readiness, the status is eligible. Zero data retention is eligible as well, but that cell needs a footnote, because restrictions apply to Covered Models. The zero data retention entry covers standard API calls for generating Claude responses.

If your matrix has a platform column too, the Messages API is available on the Claude API, Amazon Bedrock, Amazon Bedrock (bedrock-runtime), Claude Platform on AWS, Claude Models on Google Cloud (both the Anthropic-managed and the Google-managed versions) and Microsoft Foundry.